**I canceled a Message Batch on the Claude API and my script has been waiting for its status to become "canceled" ever since. Why does it never get there?**

Your loop is watching for the wrong value. Right after you cancel, the batch's `processing_status` reads `canceling`, and once the cancellation is finalized it reads `ended`, the same final status a normally completed batch has. The word `canceled` is a result type for individual requests. Poll the batch just as you would for ordinary completion, and stop at `ended`. With the Python SDK:

```python
import time
import anthropic

client = anthropic.Anthropic()
batch_id = "msgbatch_01HkcTjaV5uDC8jWR4ZsDV8d"

while True:
    batch = client.messages.batches.retrieve(batch_id)
    if batch.processing_status == "ended":
        break
    time.sleep(60)
```